A wholesale florist has just finished building a weekly stock check with Claude. During the build, one step needed figures from her inventory system, which Claude could not reach because it was never connected. She asks what she should do now.

When the build-agent skill in Anthropic's Small Business plugin finishes, the owner has a named skill that she can trigger or put on a schedule. If that new skill hit a tool that isn't connected, build-agent names the natural next step as "connect to my ERP," which is the `build-connector` skill. That skill turns the missing system into a working source. This follow-up applies only when the new skill ran into an unconnected tool, as the florist's did, so Claude would suggest `build-connector` to bring her inventory system in as a source for the stock check.